Pairing a Model Context Protocol (MCP) server with the tool search tool, the tool for searching across large tool sets, calls for a way to leave descriptions out of what the model first receives. The beta MCP connector in the Claude Messages API sends them by default. This `mcp_toolset` holds back the descriptions for the whole server:

```json
{
  "type": "mcp_toolset",
  "mcp_server_name": "example-mcp",
  "default_config": {"defer_loading": true}
}
```

The boolean responsible is `defer_loading`. It is `false` when unset, and a single tool's entry under `configs` can carry it too.